**LLM gateway rollout for Claude Code**

An LLM gateway rollout is the administrator's job of bringing an organization's gateway into use with Claude Code. The gateway is a proxy placed between Claude Code and the model provider. The rollout has two parts: deploying the gateway, and distributing its configuration. For the second part, administrators can deliver the gateway address and credential through managed settings, device management, or an `apiKeyHelper`, so that Claude Code picks them up at startup. The admin-facing checklist for this work is titled "Roll out an LLM gateway for your organization."